# Worked example: a "run in background" button with the TypeScript Agent SDK

An application built on the TypeScript Agent SDK shows each running tool call in a list. A test suite started through Bash is taking minutes and the turn is waiting on it. In the interactive terminal a person would press Ctrl+B. The equivalent on the SDK's `Query` object is `backgroundTasks(toolUseId?)`, which requires TypeScript SDK v0.2.139 or later and applies to running Bash commands and subagents.

The handler below serves two buttons. The per-row button passes the `toolUseId` of that row's tool call, which backgrounds only the command or subagent the call started. The "all" button passes nothing, which backgrounds every foreground task.

```typescript
// q is the Query object returned by query()
async function onBackgroundClick(toolUseId?: string) {
  try {
    const moved = await q.backgroundTasks(toolUseId);
    if (!moved) {
      console.log("No foreground task matched that ID");
    }
  } catch (err) {
    console.log("Nothing was backgrounded", err);
  }
}
```

Each path corresponds to a defined outcome:

- The promise gives `true` when a task was backgrounded, and also whenever `toolUseId` was omitted.
- It gives `false` when the supplied ID matched no foreground task.
- It rejects when background tasks are disabled for the session, such as with `CLAUDE_CODE_DISABLE_BACKGROUND_TASKS`. In that case nothing moves to the background.

Once the test run is backgrounded, its tool call returns to Claude at once with a result saying that it is running in the background, and the turn proceeds. Completion is reported separately: Claude Code emits an `SDKTaskNotificationMessage` when the task finishes, which is the signal the application can use to mark the row as done.